**A model parameter the server refuses**

Prompt wording is one way to change a Claude-powered app between eval rounds; server-validated configuration (a model parameter, a tool config, `effort`) is another, and it can be rejected. If the runner absorbs that rejection as retries or as cases scored zero, an entire pass gets spent on a setting that was never in effect. Sending a single case ahead reveals whether the setting was accepted, and whether it comes back echoed in responses that expose it. Eval hill-climbing calls this check a premise probe.